URLs, IP addresses, payment cards and account numbers are not specific to patients, but they count as general personally identifiable information (PII). One plugin on the Claude marketplace tokenises them alongside patient identifiers such as NHS numbers and MRNs, putting a labelled token where each value appeared. This plugin is Redacta, whose listing names those four as examples of the general PII it replaces.